**Q: I counted eleven folders under skills in the commercial-legal plugin. Is that the full set?**

Yes. The `skills/` folder of the Commercial Counsel plugin (`commercial-legal`) in Anthropic's claude-for-legal repository holds eleven skills, as shown in the README's file tree:

```
skills/
├── cold-start-interview/
├── review/
├── review-proposals/
├── vendor-agreement-review/
├── nda-review/
├── saas-msa-review/
├── renewal-tracker/
│   └── references/renewal-register.yaml
├── escalation-flagger/
├── amendment-history/
├── matter-workspace/
└── stakeholder-summary/
```

The renewal-tracker skill is listed with a reference file, `references/renewal-register.yaml`. The README's separate table of skill purposes describes nine of the eleven; `review` and `review-proposals` appear in the folder tree and in the commands table instead.